**Q: I assumed deleting a Managed Agents session gives back an empty response. Is there anything to parse?**

There is a body. The beta Delete Session endpoint of the Claude API, `DELETE /v1/sessions/{session_id}`, responds with a `BetaManagedAgentsDeletedSession` object, which serves as confirmation that the session was permanently deleted. It carries three fields:

- `type`, which is always the literal `"session_deleted"`
- `session_id`, a string with the ID of the session that was removed
- `id`, a string that is deprecated in favor of `session_id`

Your client can check that `type` equals `"session_deleted"` and log `session_id` to record which session went away.